Professors Rick Dakan (Ringling College of Art and Design) and Joseph Feller (University College Cork) are the authors of The AI Fluency Framework. Their long partnership with Anthropic produced a Claude Academy course that is based on that framework and aimed at students, titled AI Fluency for students.